After Claude drafts good variance commentary for one cost center, you will likely want the same request for the others. Stay in that chat and ask Claude to turn the request into something repeatable: give it a name such as variance-commentary, have it ask for the cost center, month, and export, leave everything else unchanged, and forbid it to send or post anything. What Claude produces is a skill, and you save it once Claude is done. This route assumes skills are turned on for you.